**`platform_skill_version_content_downloaded`**

`platform_skill_version_content_downloaded` is an activity type in the Claude Compliance API feed, `GET /v1/compliance/activities`. It records that the content of a skill version was downloaded through the Skills API. Two string fields say what was downloaded: `skill_id` contains the tagged ID of the skill, and `version` contains the version of the skill whose content was retrieved.